A review has flagged two Claude Enterprise members: one is about to hit their cap, and the other spent far more this week than last. The admin can simply reach out to either person. For the member nearing the cap, a pending increase request, when there is one, can be approved. The option that changes the cap directly for both members is `POST /v1/organizations/spend_limits` in the Spend Limits API, which sets a per-user override and overwrites any limit already set for that user and period.